A contracts attorney at a solar installer receives a homeowner's letter citing three statutes and a warranty clause. Short on time, he hopes Claude can confirm on its own that the citations are good law so he can skip checking them.

The `/demand-received` skill in Anthropic's claude-for-legal litigation-legal plugin does not hand him that shortcut. Its merit assessment does ask whether the provisions and statutes cited in a demand letter are actually applicable, but the instruction attached to that question reads: "Flag cites for user verification — do not attempt to validate law autonomously." The assessment is a structured read, not a legal opinion, and the plugin's design is that a lawyer reviews, verifies and decides. He should expect the three statutes and the clause to come back flagged, and checking them remains his task.